**Walking through a plugin's version history**

A version history longer than one response has to be fetched in steps from the Plugins API for Claude Enterprise, for instance from `GET /v1/organizations/plugins/{plugin_id}/versions`. Each response holds at most `limit` rows and a token for what follows. Hand the token back exactly as received in the `page` parameter, without decoding or altering it, and stop once it comes back `null`. Every list endpoint pages this way, and the token is the opaque cursor `next_page`.